**Archive Service Account response (HTTP 200)**

On success, the Claude API's beta Archive Service Account endpoint answers with HTTP 200 and a `BetaServiceAccount` object, which describes the named non-human identity that was archived. A sample response shows its ID, name, description, role, type, three timestamps and three actor IDs:

```json
{
  "id": "svac_01SDCCSbTxrXDpWc1phhtcfK",
  "archived_at": "2019-12-27T18:11:19.117Z",
  "archived_by_actor_id": "archived_by_actor_id",
  "created_at": "2024-10-30T23:58:27.427722Z",
  "created_by_actor_id": "created_by_actor_id",
  "description": "description",
  "name": "ci-deploy-bot",
  "organization_role": "admin",
  "type": "service_account",
  "updated_at": "2024-10-30T23:58:27.427722Z",
  "updated_by_actor_id": "updated_by_actor_id"
}
```